Keeping a research plan current takes work on two short cycles. Every quarter, the researcher marks tested assumptions in the Risk Matrix, asks whether the impact evaluation has changed, confirms that the Parameter Strategy remains optimal and refreshes the Integrated Plan. Every month brings lighter tasks: a Decision Tree update, a log of adversities and responses, notes on new papers or competitors, and a timeline adjustment when one is needed. These routines are part of the Living Documents Protocol in Skill 9, the Meta-Framework of the scientific-problem-selection skill in Anthropic's bio-research plugin (knowledge-work-plugins repository).